Go, Rust, Java and C/C++ toolchains are ready in every Claude Managed Agents (beta) cloud sandbox, the Linux container that Anthropic manages for a `cloud` environment.

| Language | Version | Package or build tools |
| --- | --- | --- |
| Go | 1.27 | Go modules |
| Rust | Stable toolchain (rustup) | Cargo |
| Java | OpenJDK 21 | Maven, Gradle |
| C/C++ | GCC 13 and Clang | make, CMake, Ninja |

The agent can use them with no installation step.